**`ANTHROPIC_GOOGLE_CLOUD_WORKSPACE_ID`: what the value looks like and where it lives**

`ANTHROPIC_GOOGLE_CLOUD_WORKSPACE_ID` holds the workspace ID for Claude Models on Google Cloud (Anthropic managed). A valid value begins with `wrkspc_`:

```bash
export ANTHROPIC_GOOGLE_CLOUD_WORKSPACE_ID=wrkspc_...
```

The Claude Console displays the ID under Settings > Workspaces. Console access is needed to see it, so a developer who lacks that access has to ask someone who has it.